The office manager at a landscaping company suspects that the monthly expense total is low because crew card purchases have not been entered in the books yet. The company uses both Ramp and Expensify, and she worries that employee paybacks could be counted twice.

Anthropic's Small Business plugin handles this in its report-builder skill. The skill draws on Ramp and Expensify for card spend, expense categories, receipts and reimbursements, which suit expense-side reports and help catch spend that has not yet hit the books. Reimbursements show up in both systems, so the skill tells Claude to choose one of them as the reimbursement source for each report, state which one it chose, and use the other only for detail that it alone holds. The skill applies the same rule to payment processors such as PayPal, Stripe and Square.